Should the worker process stay alive and take whatever sessions come in, or serve one item and hand control back? For self-hosted Claude Managed Agents (beta), the SDK class `EnvironmentWorker` answers both ways. An indefinite loop over arriving sessions is `run()`, spelled `Run()` in Go. Serving a single work item already claimed by your own polling code or by `ant beta:worker poll --on-work`, then returning once the worker is finished with its session, is `handle_item()` in Python, `handleItem()` in TypeScript and `HandleItem()` in Go.